Enterprise Frontier Safeguards (EFS) is a beta offering that gives eligible organizations Zero Data Retention when they use Claude's most capable models. With EFS, Anthropic Human Review is always off. That setting is what allows a small, specialized Anthropic team to review safety findings on Anthropic-managed storage. Traffic is still monitored under EFS: Anthropic's automated safety monitoring checks it, and no person sees the content during that automated step.